Session transcripts in Claude Managed Agents last until you delete them, including when the session runs in a self-hosted sandbox (beta), where tool calls execute on your infrastructure. The reason is that sessions are stateful resources. Self-hosting relocates tool execution, but tool inputs and outputs still flow to Managed Agents on Anthropic's side so that Claude can receive results and determine what to do next.